**Q: I assumed a Claude Tag weekly digest runs a few times and then lapses. How often do I need to renew it?**

There's nothing to renew on a cycle. A Claude Tag routine is scheduled standing work, and a weekly digest routine keeps posting on its schedule until someone in the channel changes or pauses it. If the team set it for Fridays, Claude posts the digest every Friday. When the team no longer wants it, someone has to act: anyone in the channel can stop the routine by naming it. Changes work similarly, since anyone can describe a change and Claude applies it from the next run.